When the check run for a pull request says that some review instruction files didn't fit, the fix is to make those files shorter. The figure to stay within is 150,000 bytes, summed over the subdirectory `REVIEW.md` files for the paths changed by that pull request and excluding the root file. This limit belongs to Code Review, the pull request review feature in Claude Code.